**What MCP's feature deprecation policy did not settle**

Someone looking for a Tier 1 SDK revision support window, a source of adoption telemetry, maturity tiers for features, or a deprecation signal carried in protocol messages will find no adopted rule for any of them in the Model Context Protocol's feature lifecycle policy. All four appear there only as open questions. That policy is SEP-2596 (Specification Feature Lifecycle and Deprecation Policy), created 2026-04-17, with type Process and status Final. The telemetry item concerns the "negligible adoption" ground for deprecating a feature. Protocol changes made after finalization are not reflected in SEP-2596.